A pub-quiz app checks whether a typed answer such as "the Nile" matches the expected one. On Claude Fable 5.1, the prompt line "answer directly without deliberating" usually kept these checks quick. After the move to Claude Fable 5.2, players wait noticeably longer.

The line no longer does that job. In Anthropic's testing, an instruction of this kind didn't keep Claude Fable 5.2 from thinking at `medium` effort or higher. From `high` upward, the model thinks ahead of almost every reply, and `high` is the API default. The control to use is the effort parameter, which sets thinking depth and has five levels: `low`, `medium`, `high`, `xhigh`, and `max`. When simple turns are too slow or too expensive, run those turns at a lower effort level rather than rewording the prompt.